A crossword-clue generator's grading script keeps every result in a Python list and saves the list on its final line. Before a long overnight run against the Claude API, a reviewer points out that one unhandled exception near the end would throw away every finished case.

An eval runner for a Claude app should write each result row as its case completes, not in one batch at the end. The usual target is `results.jsonl`, a file with one JSON object per case:

```python
import json

def save_row(row, path):
    with open(path, "a") as f:
        f.write(json.dumps(row) + "\n")
```

Calling `save_row` right after each clue is graded means that a crash mid-run costs only the cases still in progress. The finished rows stay on disk, and a resumed run can skip them.